**Test plan: a footnote renderer for cited Claude API responses**

*Scope.* The renderer receives the JSON `content` array of a Messages API response produced with citations enabled and turns each citation into a footnote. The tests use Python dictionaries as fixtures.

```python
DOC = "The grass is green. The sky is blue."

def footnotes(content):
    return [c for block in content for c in block.get("citations", [])]

def test_linking_block():
    assert footnotes([{"type": "text", "text": " and "}]) == []

def test_char_ranges():
    assert DOC[0:20] == "The grass is green. "
    assert DOC[20:36] == "The sky is blue."

def test_single_page():
    c = {"start_page_number": 5, "end_page_number": 6}
    assert list(range(c["start_page_number"], c["end_page_number"])) == [5]
```

**Case 1: blocks without citations.** The answer arrives as several `text` blocks. Only those that state a supported claim have a `citations` array, so a connector such as " and " must pass through without error.

**Case 2: character ranges.** A `char_location` end index is exclusive. The range 0 to 20 yields the first sentence with its trailing space, and 20 to 36 yields the second.

**Case 3: page labels.** A `page_location` with `start_page_number` 5 and `end_page_number` 6 means page 5 only. The footnote must read "p. 5".

**Case 4: several documents.** The fixture cites a plain text document at `document_index` 0, a PDF at 1 and a custom content document at 2, each with a different citation type. Every footnote must show the matching `document_title`.

**Case 5: paraphrase.** A model such as `claude-opus-5-6` may phrase a claim differently from its source. With block text "important findings" and `cited_text` "These are important findings.", the footnote must quote `cited_text`, and no check may require the two strings to match.